# Backlog triage: five requests against our browser and desktop agent

Our agent runs on the browser and computer toolsets, which are in beta in Anthropic's Python and TypeScript SDKs. Each request below was checked against what the toolsets allow.

**"Run several desktop actions in parallel."** Closed. Calls on a single toolset, browser or computer, execute one after another, and that behavior can't be switched off.

**"Let operators swap the URL policy mid-session."** Closed as written. No constructor option can be altered after the instance is built. That covers `configs`, `confirm`, `url_policy`, `file_policy` and `tool_configs`, along with the TypeScript spellings `urlPolicy`, `filePolicy` and `toolConfigs`.

**"Have the SDK shrink large screenshots."** Reassigned to our driver, the code that operates the desktop. The SDK leaves a computer toolset's images at the size it receives them, and the Claude API rejects one that is over the model's limits.

**"Tell the approver which button is about to be clicked."** Not available from the SDK's inputs. For a computer call, `confirm` (the callable that approves or refuses each call) is given the tool and its input, never the screen, and those don't show what a click at some point does. The browser side has a related limit: approval is based on the last state report, the page may have changed since, and the SDK doesn't check it again before running the call.

**"Move the Python service to async."** Accepted. The async classes are `BetaAsyncAbstractBrowserToolset20260801` and `BetaAsyncAbstractComputerToolset20260801`, described in the Python SDK's browser and computer toolset guides.